A Claude Managed Agents agent can end up paused a second time even though an administrator clicked **Resume** and confirmed with **Resume agent**. Resuming gives no exemption from later checks, and the very next risk detection check can pause the agent again. The condition for this is that automatic pause is turned on.